Comparing a CA certificate you hold with the one attached to an Anthropic tunnel means matching three details of the hash: the algorithm is SHA-256, the input is the certificate's DER encoding, and the output is lowercase hexadecimal. The Anthropic Terraform provider reports the value computed this way in the read-only `fingerprint` attribute of its `anthropic_beta_tunnel_certificate` data source.